Answer text does not come in one piece from a streamed Claude API request; it arrives incrementally across events. A TypeScript SDK handler prints it live by writing every piece with `process.stdout.write` as soon as its event is received. The events to act on are the `content_block_delta` ones, the piece is `event.delta.text`, and the delta type that identifies answer text is `text_delta`.

```typescript
// stream is the result of client.messages.stream(...)
for await (const event of stream) {
  switch (event.type) {
    case "content_block_delta":
      switch (event.delta.type) {
        case "text_delta":
          process.stdout.write(event.delta.text);
          break;
      }
      break;
  }
}
```